# How to confine Read, Grep and Glob with a PreToolUse hook (Python Claude Agent SDK)

Claude Code extends `Read` permission rules to `Grep` and `Glob` best-effort only. To make read confinement hold regardless, write a PreToolUse hook, as the Claude Cookbook's scheduled repository reviewer does.

1. Define an async callback taking `(input_data, tool_use_id, context)`. It reads `tool_name` and `tool_input` from `input_data`.
2. Resolve the `file_path` or `path`, following symlinks, and deny anything outside the repository. An in-repository link that lands outside is denied too.
3. Deny `Glob` patterns that start with `/` or `~`, contain a `{` brace, or carry a `..` segment.
4. Return `{}` for calls you do not deny.

```python
def deny_reads_outside_repo(repo: Path):
    def denial(reason: str) -> dict[str, Any]:
        return {
            "hookSpecificOutput": {
                "hookEventName": "PreToolUse",
                "permissionDecision": "deny",
                "permissionDecisionReason": reason,
            }
        }

    async def deny(
        input_data: dict[str, Any], tool_use_id: str | None, context: HookContext
    ) -> dict[str, Any]:
        tool_input = input_data.get("tool_input") or {}
        raw = tool_input.get("file_path") or tool_input.get("path")
        if raw:
            candidate = Path(raw).expanduser()
            if not candidate.is_absolute():
                candidate = repo / candidate
            candidate = candidate.resolve()
            if not candidate.is_relative_to(repo):
                return denial(f"path outside the repository under review: {candidate}")
        if input_data.get("tool_name") == "Glob":
            pattern = tool_input.get("pattern")
            if isinstance(pattern, str) and (
                pattern.startswith(("/", "~")) or "{" in pattern or ".." in pattern.split("/")
            ):
                return denial(f"glob pattern may leave the repository under review: {pattern}")
        return {}

    return deny
```

5. Register it in `ClaudeAgentOptions` for all three tools:

```python
hooks={
    "PreToolUse": [
        HookMatcher(matcher="Read|Grep|Glob", hooks=[deny_reads_outside_repo(repo)])
    ]
},
```

6. Optionally add a second layer. The reviewer's companion script keeps its env and session files in a service directory. The hook already denies reads there, and the script independently blocks `Read` on it:

```python
if service_dir is not None:
    options.disallowed_tools = [f"Read(/{service_dir}/**)"]
```

This rule is set only when `service_dir` is passed to the recipe's options builder, `review_options`. The recipe's notebook calls leave it unset.